`event.Delta.Text` holds streamed text on events from the Anthropic Go SDK's beta streaming tool runner, created by `client.Beta.Messages.NewToolRunnerStreaming` to build Claude's messages and run their tool calls. The field is empty unless the event is a text delta, meaning an event that carries a piece of text. Printing it for every event therefore outputs the streamed text directly.

```go
for events, err := range runner.AllStreaming(ctx) {
    if err != nil { log.Fatal(err) }
    for event, err := range events {
        if err != nil { log.Fatal(err) }
        fmt.Print(event.Delta.Text) // empty unless the event is a text delta
    }
}
```